Result is the options-table column that carries a lever's measurements in a measured latency-optimization search for a Claude API workload. It opens with a ratio to the baseline, which is the current setup, and that ratio's interval. The baseline figure comes from the same pass, where a pass is one interleaved run of several configurations over the same tasks with the baseline always included. Quality follows the ratio, and cost per task comes last. The column's full heading is `Result: seconds, quality, cost`.